**A case practice prompt for Claude**

An effective prompt for consulting case practice with Claude has two parts. The first part covers setup: it asks Claude to extract the uploaded case's data into a spreadsheet model with formulas and frameworks, and to say which questions deserve focus. The second part sets up the later review: it tells Claude that the finished analysis and recommendation will be shared, and asks Claude to review it like a senior partner would, checking the numbers, evaluating the logic, and stating specifically what needs improvement.